A property manager files maintenance tickets in an old desktop program that has no API. Her developer built an agent that looks at screenshots and clicks through the forms, but on an earlier Claude model it sometimes confuses two similar buttons or overlooks a dropdown.

Driving a program through its screen like this is computer use, and it depends on how well the model sees. Claude Opus 4.5 and Claude Opus 4.6 have stronger vision than previous Claude models, and that improvement carries over to computer use: they interpret screenshots and UI elements more reliably. Switching the agent to one of these two models addresses the misread controls directly. For a further boost on dense screens, Claude can also be given a crop tool or agent skill to zoom in on relevant regions.